Segments, tags, automations, events and account users in Kajabi each have a matching tool that Claude can use. Four of the names begin with `create_`: `create_event`, `create_automation`, `create_tag` and `create_segment`. The fifth, for account users, is `add_account_user`. They are part of the Kajabi connector, which lets Claude manage a creator business directly inside Kajabi.